**Q: We already have an internal tool that fetches a bearer token Google Cloud's Agent Platform accepts. Can Claude Desktop just reuse it?**

It can, through a credential helper. Claude Desktop on 3P has the `inferenceCredentialHelper` setting for organizations whose tooling already obtains a bearer token accepted by Google Cloud's Agent Platform (formerly Vertex AI). The helper is an executable that prints a token, and the app sends that token as the bearer token on each inference request. Plan for two consequences. The helper executable must be present on every device, so it becomes part of your device deployment. Whether Cloud Audit Logs show a per-user identity is not fixed by the app; it depends on what the helper obtains.